**The `status[]` query parameter**

`status[]` filters the results of `GET /v1/organizations/spend_limit_increase_requests`, the Claude API's beta organization endpoint for listing spend limit increase requests. The parameter is optional and takes an array of `BetaSpendLimitIncreaseRequestStatus` values. Three values exist: `"approved"`, `"denied"` and `"pending"`. When `status[]` is omitted, the endpoint returns requests of all statuses.

```bash
curl -g "https://api.anthropic.com/v1/organizations/spend_limit_increase_requests?status[]=pending" \
    -H 'anthropic-version: 2026-10-21' \
    -H "Authorization: Bearer $ANTHROPIC_API_KEY"
```